**One of our older services runs on Python 3.9 and installs `anthropic` without an upper bound. Is the next rebuild going to pull in 1.x and fall over?**

It won't. Version 1.x of the `anthropic` Python SDK needs Python 3.10 or newer, and on a 3.9 interpreter `pip` keeps resolving the last 0.x release. Your rebuild stays on the 0.x line, and none of the 1.x changes reach the service.

That protection ends when the service moves to a newer Python. From 3.10 onward, an unbounded requirement can resolve to 1.x, so plan the SDK upgrade together with the interpreter move. The same behaviour explains why `pip` on a 3.9 machine never seems to find 1.x.